A `404` that follows a server error can be good news. If you try to remove an end customer's record on Claude Platform, get a server error, send the same request again, and then see `404`, the original attempt succeeded. Sending it again is the right response to the server error. This behavior applies to user profile deletes made through `DELETE /v1/user_profiles/{id}`.